The Research Desk workshop server, which orchestrates the app's Claude Managed Agents sessions, resolves its own credential. It can take it from any of four places:

- `ANTHROPIC_API_KEY`
- `ANTHROPIC_AUTH_TOKEN`, for `sk-ant-oat0…` bearer tokens
- Workload Identity Federation environment variables
- an Anthropic CLI profile

The browser never handles a key.